**Q: On the `/usage` screen in Claude Code, can I switch between today's numbers and the whole week? And a colleague says pressing F does something there, but it does nothing for me.**

Press D for the last 24 hours of the `/usage` plan breakdown and W for the last 7 days. Those keys run `settings:periodDay` and `settings:periodWeek` in the `Settings` keybinding context.

F runs `settings:fixUsage`, which sends your session the `/usage` recommendations that Claude Code can apply. Two conditions govern it: you need Claude Code v2.1.305 or later, and the `/usage` footer has to be offering a fix. Check both of those if the key has no effect for you.